The MCP protocol is the means by which remote MCP servers make various services and tools accessible remotely. Companies deploy these servers, and developers on the Claude API connect to them with the Anthropic MCP connector API. The result is a larger set of capabilities for the developer building with Claude and also for the end users of what that developer builds. Connections should be limited to trusted servers whose security practices and terms have been reviewed.